**Troubleshooting: fields missing or not accepted on Claude API user profiles**

A user profile is a record of an entity that a platform serves through the Claude API, created with `POST /v1/user_profiles`. Several surprises with this endpoint trace back to an older beta header.

**The response has no `enforcement_actions` or `enforcement_status`.** Both fields are absent under `user-profiles-2026-09-04` and earlier beta headers. Do not read a missing array as a clean record. When the field is served, a profile with no open enforcement action shows an empty array.

**The response has no `access_type`.** The legacy `user-profiles-2026-03-24` beta header leaves this field out of the returned object. Otherwise it reads `application` (the default, an individual end-user of the platform's product) or `passthrough` (a company the platform resells Claude access to).

**`external_user_details` is not accepted.** The legacy `user-profiles-2026-03-24` and `user-profiles-2026-08-18` beta headers take the top-level `external_id` in its place, and the second of them also takes `external_user_onboarded_at`. Where the object is accepted, all seven fields are optional: `account_status`, `country`, `email_hash`, `entity_type`, `name_hash`, `onboarded_at` and `reference_id`.

**Requests are not attributed to the customer.** Creating the profile gives you an ID that you then send yourself. Put it in the `anthropic-user-profile-id` header of a Messages, Message Batches or token counting request:

```http
anthropic-user-profile-id: uprof_...
```

Verify that the value is the `id` of the returned `UserProfile` object, which carries the `uprof_` prefix and sits beside `type` (always `user_profile`) and the RFC 3339 `created_at` timestamp. An ID starting with `enac_` belongs to an enforcement action.